**Bug-for-bug first, fix after parity**

"Translating, not improving" is the posture of section S0 in the rulebook used for migrating toml 0.10.2 to TypeScript, and it decided a case where the Python output was malformed. Python leaves a newline inside a nested inline table:

```
t = { a = { x = 1 }\n, b = 2 }
```

The rulebook port (Translation A) reproduced the invalid text and won. The scratch port (Translation B) wrote valid TOML through `dumpInlineTable`, admittedly the behavior the library should have, but the fix was deferred until after parity under Amendment 1. The run1-toml difference report in Anthropic's `code-migration-kit-with-claude-code` repository recorded this as "rulebook right".